A researcher who wants help with only one part of choosing a scientific problem, for example pivoting after a roadblock, does not need to work through an entire workflow in Claude. Another researcher may prefer a collaborator for every stage from start to finish. Both approaches are supported by the Scientific Problem Selection skill, which serves any single step or the full process end to end.